# How to Start a Listener That Classifies Incoming Email (Email-Agent Demo, TypeScript)

These steps follow the Finance Email Tracker, the sample listener in the UI State and Components Specification of the email-agent demo in `anthropics/claude-agent-sdk-demos`. A listener is a script that handles an email event, and this one tracks expenses and income found in mail automatically.

**1. Create the file.** The sample lives at `agent/custom_scripts/listeners/finance-email-tracker.ts` and imports `ListenerConfig`, `ListenerContext`, `ListenerResult` and `Email` from `'../types'`.

**2. Export a `config`.** Fill in `id`, `name`, `description`, `enabled` and `event`.

```typescript
export const config: ListenerConfig = {
  id: "finance_email_tracker",
  name: "Finance Email Tracker",
  description: "Automatically tracks expenses and income from emails",
  enabled: true,
  event: "email_received"
};
```

**3. Export an async `handler` and classify the message.** Build a prompt from the subject, the sender and the first 1000 characters of the body, pass a JSON schema, set `model: "haiku"`, and cast the answer to your own interface. Below, `schema` stands for that JSON schema object and `FinancialClassification` is the interface describing its fields.

```typescript
export async function handler(
  email: Email,
  context: ListenerContext
): Promise<ListenerResult> {
  const classification = await context.callAgent({
    prompt: `Analyze this email and extract financial information:
Subject: ${email.subject}
From: ${email.from}
Body: ${email.bodyText?.substring(0, 1000)}`,
    schema,
    model: "haiku"
  }) as FinancialClassification;

  if (!classification.isFinancial || classification.confidence < 0.7) {
    return {
      executed: false,
      reason: `Not a financial email (confidence: ${classification.confidence})`
    };
  }
  // state updates and labels follow
}
```

**4. Stop early on a weak result.** The guard returns before any write happens. Mail that is judged non-financial, or that scores under 0.7 confidence, changes neither the stored UI state nor the email's labels, and the `reason` records the score.